The quick start path of the ai-governance-legal plugin's `cold-start-interview` skill, in Anthropic's claude-for-legal repository, covers only Part 0 (role, practice setting, integrations) and regulatory scope. Everything else in the config is written with `[DEFAULT]` markers. Two commands let the user go further later, the first running the whole interview and the second redoing one part:

```
/ai-governance-legal:cold-start-interview --full
/ai-governance-legal:cold-start-interview --redo <section>
```